Some ways of spending less on the Claude API alter the capability that a task receives. Setting a budget does so, as does changing the effort, picking a different Claude model, or arranging the work across several models in a multi-model architecture. Since all four buy savings with intelligence and change what the model is able to do, they form the group of cost levers named tradeoffs.